Kickoff is at seven, and the stadium catering crew is coordinating stock with Claude in Slack. At six, a developer finishes a new allergen-lookup add-on and wonders whether to ship it now.

Waiting is the safer choice. The crew's channel uses a Claude Tag Bundle, which gives Claude tools in Slack and loads plugins into its sessions. Updating that Bundle's plugin list through the Claude Tag API can end a running session in a channel that uses the Bundle and start a new one in its place, which interrupts work in progress.

The update also introduces code. An added plugin's hooks and MCP servers run in the sessions that use the Bundle, so the plugin deserves a review first. He can schedule the update for a quiet hour after that review. The API is a beta offered to Claude Enterprise organizations only.